**Where do the overall Level 3 scores end up in the Claude Cookbook RAG guide, and what are the fields called?**

They are written to `evaluation/json_results/evaluation_results_level_three.json`. The Claude Cookbook's "Retrieval augmented generation" guide (July 2024) labels this run "Summary Indexing + Re-Ranking" and stores five aggregate metrics: `average_precision`, `average_recall`, `average_f1`, `average_mrr` (MRR is Mean Reciprocal Rank) and `end_to_end_accuracy`. The first four describe retrieval, and the last describes the final answers. The Python code is:

```python
with open("evaluation/json_results/evaluation_results_level_three.json", "w") as f:
    json.dump(
        {
            "name": "Summary Indexing + Re-Ranking",
            "average_precision": avg_precision,
            "average_recall": avg_recall,
            "average_f1": f1,
            "average_mrr": avg_mrr,
            "end_to_end_accuracy": e2e_accuracy,
        },
        f,
        indent=2,
    )
```

Per-question scores are saved separately, in a CSV file.